Storage through the Files API (`/v1/files`) on Claude Platform is persistent. An uploaded file receives a `file_id`, stays available for many requests, and is retained until someone explicitly deletes it or its configured expiration arrives. Delete is one of the API's management operations, next to list and retrieve, and deleting a file is free. The Files API is not eligible for zero data retention (ZDR), and this retention rule is the detail given with that status.